Fans of a local concert calendar submit venue pages, and an agent is supposed to read each page and extract the show dates. It tries a venue's address and the tool result comes back as `url_not_in_prior_context`.

In self-hosted Claude Managed Agents, the `web_fetch` tool won't retrieve arbitrary addresses. It accepts only URLs that come from certain sources, and this error means the address didn't qualify. The remedy is on the client side: include the venue's URL in a user message sent to the session.

Suppose one venue still fails after that change. The developer should open the link and see whether it redirects to another site, as it might if the venue moved to a new domain. If so, the client should send the final URL in place of the original one.